Four roles can be assigned when a service account is added to a workspace in the Claude API: `"workspace_user"`, `"workspace_restricted_developer"`, `"workspace_developer"` and `"workspace_admin"`. Together these values make up the type `NoBillingWorkspaceRole`, which leaves out `"workspace_billing"`. The chosen value is sent in the request body as `workspace_role` when calling Add Workspace To Service Account at `POST /v1/organizations/service_accounts/{service_account_id}/workspaces`.